**One line per successful request, with stop reason**

*Quick one. Claude PHP SDK, message batch already ended. I want terminal output like "id: why it stopped", successes only.*

Stream the results, filter on the result type, and echo two properties:

```php
foreach ($client->messages->batches->resultsStream($batch->id) as $entry) {
    if ($entry->result->type === 'succeeded') {
        echo $entry->customID, ': ', $entry->result->message->stopReason, "\n";
    }
}
```

`$entry->customID` is the ID you assigned when you submitted the request, and `$entry->result->message->stopReason` is the stop reason on Claude's response. The `if` skips entries whose type is `'errored'`, `'canceled'` or `'expired'`, so those requests print nothing. Results arrive in any order, which means the lines may not follow your submission order; the ID at the start of each line tells you which request it describes.